**My agent config has no place for a token budget on reasoning**

*In my Messages API scripts I send `thinking.type: "enabled"` plus `budget_tokens`. What's the equivalent field when I build on Claude Managed Agents?*

There is no such field. That setting is extended thinking, a legacy feature where you pick a per-request token budget for reasoning, and Managed Agents doesn't let you set it. What Managed Agents does depends on the model. On Claude 4.5 models it turns on manual thinking by itself, with a fixed budget that you can't change. On newer models it uses adaptive thinking. Either way the number isn't yours to choose, so set effort on the agent's model instead. Setting a budget yourself is possible only on the Messages API.